Members of a cycling club paste event pages into a trip-planning bot, often trimmed to something like `example.com/docs`. The developer was about to write code that adds the missing prefix, and she also wants to name a route page in the goal she sets for the session.

Claude Managed Agents (beta) restricts `web_fetch` to URLs that have already appeared in the session, and both of her cases are accepted sources. A URL in the text of a user message counts, including end-user text that the app relays. A URL in the description of a `user.define_outcome` event counts as well. An address can count even when it is written without `https://`.

Links that show words instead of their address, such as "Contact support", are less reliable, because `web_fetch` cannot always open them. When such a page matters, send its URL in a user message.